# How to Check a Cross-System Integration with the scvi-tools Skill

The scvi-tools skill in the bio-research plugin (repository anthropics/knowledge-work-plugins) includes a reference on batch correction with sysVI, System Variational Inference. In that reference a "system" is a technology, study or lab, and the integrated embedding is stored in `adata.obsm["X_integrated"]`. It evaluates that embedding in three ways.

**1. Look at it.** Draw three UMAP panels next to each other, colored by system, by cell type and by a marker gene. `CD3D` is the example marker.

```python
import matplotlib.pyplot as plt

fig, axes = plt.subplots(1, 3, figsize=(15, 4))
sc.pl.umap(adata, color="system", ax=axes[0], show=False, title="By System")
sc.pl.umap(adata, color="cell_type", ax=axes[1], show=False, title="By Cell Type")
sc.pl.umap(adata, color="CD3D", ax=axes[2], show=False, title="CD3D Expression")
plt.tight_layout()
```

**2. Benchmark it.** The scib-metrics package supplies a `Benchmarker` class.

```python
from scib_metrics.benchmark import Benchmarker

bm = Benchmarker(
    adata,
    batch_key="system",
    label_key="cell_type",
    embedding_obsm_keys=["X_integrated"]
)

bm.benchmark()
```

Read the key metrics in two groups. ASW_batch and graph connectivity measure batch mixing. NMI, ARI and ASW_label measure biological conservation.

**3. Compute LISI scores.** LISI is the Local Inverse Simpson's Index, and it is calculated once for systems and once for cell types.

```python
from scib_metrics import lisi

batch_lisi = lisi.ilisi_graph(adata, batch_key="system", use_rep="X_integrated")
ct_lisi = lisi.clisi_graph(adata, label_key="cell_type", use_rep="X_integrated")

print(f"Batch LISI: {batch_lisi.mean():.3f}")
print(f"Cell type LISI: {ct_lisi.mean():.3f}")
```

The two printed means point in opposite directions. For batch LISI, a higher value means that the systems mix better. For cell type LISI, a lower value means that cell types are better preserved.